**First time opening Claude Code in my team's repo. What should I set up before asking it to write code?**

Begin with `/init`, which generates a starter `CLAUDE.md` file for the project, and follow it with `/memory` to refine that file. The exception is a repository that already has an `AGENTS.md`: in that case you can skip those two steps. Next, run `/mcp` to set up any MCP servers the project needs, and `/permissions` to set your approval rules. If you want subagents, which Claude delegates side tasks to, ask Claude to create them for you.